The `quote-build` skill of Anthropic's Claude for Manufacturing plugin keeps setup, a cost per job, apart from run, a cost per piece, at every rung of its hours ladder. A source that gives only a lumped total has an unknown split, which the skill states and never re-amortizes: 25 hours for 200 pieces is not 0.125 h/pc at a quantity of 50, because nobody knows how much of the 25 was setup. For quantity-break arithmetic it uses the highest rung that carries a split and shows the lumped figure beside it at its original quantity.